**Q: One export says `4471B` and the parts list says `PN-4471-B`. I assume the data-consolidate skill always treats a missing prefix as the same part?**

Not always. In the Claude for Manufacturing plugin, `data-consolidate` cleans up keys with a normalization ladder, five rules applied in order: trim, case, punctuation, leading zeros, revision suffix. A missing part prefix counts as part of rung 3, the punctuation rule, on one condition only: exactly one part on the dataset's `parts` tab matches once its prefix is dropped. If `PN-4471-B` is the sole part that matches `4471B` that way, rung 3 covers it. If two parts would match, or none, the missing prefix is not part of rung 3. When the rule does apply, the ladder states which prefix it used.